# Design note: an adoption dashboard on List User Activity

The dashboard reads the Claude API's `GET /v1/organizations/analytics/users` (Claude Enterprise plan, API key with the `read:analytics` scope) and has three views.

## Group view

```
GET /v1/organizations/analytics/users?date=2026-03-10&group_by[]=rbac_group_id
```

Rows are per member by default. The one supported grouping, `rbac_group_id`, aggregates them per RBAC (role-based access control) group, and any other dimension returns 400. Grouped rows carry the dimension value as an additional field and paginate through `next_page`. Because a user is attributed to every group they held at any point during each covered UTC day, the rows are not an exclusive partition and can add up to more than org-level totals. The dashboard therefore never derives an organization total by summing groups.

## Member view

Clicking a group sends `filter[]=rbac_group_id:{id}`. The tagged id (`rbac_group_...`) emitted in responses and by the spend-limits API works here, as does a bare group UUID. Matching follows time-of-usage attribution: users who held the group at any point during each covered UTC day. Column headers map to `order_by`, whose default is `email_address`. Sortable columns come from the supported list, for example `web_search_count`, `chat_metrics.message_count`, `cowork_metrics.action_count`, `design_metrics.message_count` and `office_metrics.excel.message_count`, since an unsupported value returns 400.

## Project view

This view filters on `project_id` (`claude_proj_...`) and sends neither grouping nor a group filter, which cannot accompany it. It displays `chat_metrics` and `chat_cowork_unified_metrics.chat` side by side: for any day on which a member sent a chat message in Chat and Cowork unified, the member's entire project activity for that day lands in the second object and not the first.